A Python developer writing the import lines for a customer-facing store assistant keeps mixing up directory names, pip names and module names. The shopping agent in `anthropics/commerce-agents` is divided as follows.

| Directory | pip package | Import | Holds |
|---|---|---|---|
| `shopping-agent/core/` | `shopping-agent-core` | `shopping_agent` | types, `StorefrontBackend`, prompt, tool contracts, gates, executor |
| `shopping-agent/runtime-messages-api/` | `shopping-agent-runtime` | `shopping_agent_runtime` | `ShoppingAgent`, the turn loop on the Messages API |
| `shopping-agent/runtime-agent-sdk/` | `shopping-agent-sdk` | `shopping_agent_sdk` | the Agent SDK version, with a console |

A fourth directory, `shopping-agent/managed-agents/`, has no pip package listed; it contains the manifest and storefront MCP server for Managed Agents. Since she is using the Messages API, her imports come from the first two:

```python
from shopping_agent import ShoppingAgentConfig
from shopping_agent_runtime import ShoppingAgent
```